**A small surcharge to store, a large discount to reuse**

Reusing stored text costs 2.5% of the normal input price on Claude Fable 5.2 and Claude Fable 5.1, 5% on Claude Opus 5.5 and Claude Sonnet 5.5, and 10% on most models. The discount therefore has to be checked for the model in use. Storing the text in the first place carries a surcharge of 25% over normal input. In the Claude API these two charges are the cache read and the cache write of prompt caching.